A property management company tracks its certificate authorities (CAs) in a spreadsheet, with guesses such as "probably the east cluster" beside each row. Claude reaches the company's repair-ticket MCP server through an MCP tunnel in Claude Enterprise, and the spreadsheet no longer matches reality.

The CA fingerprint settles the question without guessing. It is a SHA-256 fingerprint, printed as 64 hexadecimal characters, and each install of the tunnel stack can be checked for its own. Comparing those 64 characters with the CAs listed under **Certificates** on the tunnel's page shows which one belongs to that install.

The company prints the value on every install before asking an Owner (Owner or Primary Owner) to revoke a CA, because an install still using a revoked CA fails requests immediately. For an install on a release before 3.0.0, the fingerprint comes from the Anthropic account team, and no certificate is revoked until then.